**Q: I mostly use Claude Code in the terminal, but sometimes I'd rather work in VS Code or the desktop app. Are my conversations stuck in the CLI?**

They aren't. The Claude Code VS Code extension shares the CLI's conversation history, so the conversations you have in the terminal and in the extension belong to the same history. The desktop app can also resume a Claude Code CLI session, meaning a saved conversation tied to a project directory. If you begin a task on the command line, you can pick that session up in the desktop app later instead of explaining the task again in a new conversation.